Sofia added her language-flashcard server to Claude by URL, and its app appeared on her **Artifacts** page. She announced the launch, and replies came in from users who couldn't find it. They had installed the same server from its Community listing in the directory.

Seeing an MCP App while testing doesn't prove that others see it. The listing comes from a global entry point, a mark on a connector tool, and it depends on how each person got the connector. Sofia keeps the entry point on the connector that she added by URL. People who install the Community listing get no entry point, so they open the app by asking Claude in a conversation. For directory users to qualify, the connector needs to move from Community to Verified through connector verification.